**Q: If Claude uploads a phone photo to one of our company's MCP servers, does the location tag go along with it?**

It depends on the destination. In Claude Desktop on 3P, version 20.10192.0 or later, the app removes location and camera details from a JPEG, PNG, WebP, HEIC, or AVIF photo before sending it to a managed MCP server. There are two exceptions.

First, any details that Claude Desktop can't read stay in the photo. Second, photos that Claude uploads to Google Drive keep their location and camera details if you signed in to Google's own Drive server and not to a gateway in front of it. People who can open that photo in Drive can then see where it was taken.